A game studio on a Claude Enterprise plan has separate custom roles for engine programmers and QA scripters. The studio's admin, Tomás, wants the scripters held to a lower ceiling on one model while the engine team keeps the higher settings.

Organization effort limits in Claude Code handle this. An admin on a Claude Enterprise plan sets a maximum effort level per model for each custom role, alongside the role-level organization model restrictions that control which models members can run. The feature requires Claude Code v2.1.195 or later, so Tomás should confirm his team's versions.

Effort limits are delivered together with organization model restrictions and reach the same sessions: those on the Anthropic API and LLM gateway deployments. If some machines use another provider, such as Amazon Bedrock or Microsoft Foundry, the role limits don't reach them. The `maxEffortLevel` managed setting caps effort there instead.